**Q: Which tools in the Mercury plugin for Claude move money, and how do I see what's awaiting approval?**

Two tools deal with moving money: `requestSendMoney` and `requestTransferMoney`. They set up payments and transfers for approval in Mercury.

For the approval requests themselves, the Mercury plugin has three more tools: `listSendMoneyApprovalRequests`, `listTransferMoneyApprovalRequests` and `getTransferMoneyApprovalRequest`. The first is named for send-money requests and the other two for transfer requests.

The plugin's listing in the Claude marketplace cautions that AI-generated responses and suggested actions may vary and are not guaranteed, and it asks you to review outputs before taking action.